**I administer our HighQ instance. My understanding is that the Claude plugin lets admins look at audit history. Is that correct?**

Yes. The HighQ plugin for Claude lets administrators review audit history across HighQ sites and iSheets. Two of the plugin's tools cover this: `list_system_audit_events` and `list_isheet_audit_events`, the second of which is specific to iSheets. Its marketplace listing describes audit review as something administrators can do, and, as with everything else in the plugin, access is read-only and follows existing HighQ permissions.